HTTP 403 is what the Claude API answers when an access token minted through Workload Identity Federation calls an endpoint that its scope doesn't cover. The reach of the token comes from the federation rule, which carries a value of `org:admin`, `flagged_messages:read`, `workspace:manage_tunnels`, `workspace:inference`, or `workspace:developer`. The rule field to check after such an error is `oauth_scope`.